Red Team Access in Anthropic's Cyber Verification Program (CVP) is meant for penetration testing firms and in-house red teams whose core work is offensive. That shapes who should apply when testing is outsourced. If an organization relies on outside testers, the testing firm should be the one to apply to the program, not the organization being tested. The firm then prepares the evidence required for its own applicant category.